**Reference: what Claude Tag does with each connected tool**

In Claude Tag, a connected tool is a system that an admin has linked to a channel, such as a codebase, CRM, data warehouse or tracker. After the connection, Claude can read from the tool and act in it from the same thread where the request was made. Asking "@Claude what tools can you use in this channel?" shows the current reach.

**Codebase (engineering channel).** Claude reads code, writes fixes and opens pull requests under its own account. It reports each step into the thread where the bug came up.

**CRM and support tools (customer or feedback channel).** Account notes, support tickets and feedback channels are drawn on at once. Claude shows the messages and accounts behind every claim it makes.

**Data warehouse (data or metrics channel).** Claude writes the query, runs it and posts the chart. The SQL appears in the thread with the chart.

**Document store (docs or policy channel).** Answers come from the current version of the document, with the relevant passage quoted and linked.

**Ticket or project tracker (team working channel).** Claude reads the tracker and the channel discussion together, then reports who is blocked, on what and for how long.

Work done in a connected tool, such as a pull request opened, a ticket filed or a record updated, has its result posted back in the thread. It is one of several forms a response can take. The others are a plain message, an attached file or chart with a note on its sources, an interactive page, and an output that Claude keeps current.